**Worked Example: Clearing a Brand Name in Three Jurisdictions with Haloo Trademark Clearance**

Suppose a company has chosen a new brand name and wants it cleared in three jurisdictions. It uses Haloo Trademark Clearance, from the Claude marketplace, to search for conflicting trademarks.

*Counting the searches.* Every Haloo search covers one mark in one jurisdiction. One name in three jurisdictions therefore needs three searches. Global clearance follows the same pattern, running as separate jurisdiction-by-jurisdiction searches.

*Running the first one.* The company asks Claude to run a clearance search for the name in the first jurisdiction.

*Reading the output.* According to Haloo's listing, every search generates two things. One is a ranked retrieval set with conflict scores, in which results are ordered by likelihood of confusion and each carries a legal rationale. The other is an editable clearance memorandum, which contains a stoplight risk assessment, key citations and legal analysis specific to the jurisdiction. After all three searches, the company would hold three retrieval sets and three memoranda.

*Handling a conflict.* Imagine that the second search turns up conflicts. The company can ask Claude to suggest alternative name options. If it picks one alternative and wants that name cleared in the same three jurisdictions, three more searches are required, for six in total.

*Drafting.* Having settled on a name, the company can ask Claude to draft a trademark application with the best filing strategy given the results.